To intercept, gate, render or audit something a Claude API agent does, the harness (your code for handling tool calls) needs a hook tied to that one action, with typed arguments it can read. Bash does not supply this, since it passes along only an opaque command string. The way to get such a hook is to promote the action from bash to a dedicated tool.